The `onboarding` skill of the Automation Anywhere Code plugin, listed in the Claude marketplace, is a guided setup done one time per machine. It connects the plugin's `build` skill, which creates Automation Anywhere solutions, to a real Automation Anywhere Control Room tenant. During setup it collects the Control Room URL, username and API key, and it validates them.